Expecting a familiar warning line about unloaded text, a developer at a gym-class booking app opens the delete prompt and reads different wording. The entry he picked carries a note saying it isn't in effect.

He has hit a special case on the Security posture page in claude.ai. It applies when an attestation, the value saved on a control, is Accepted risk or Failed, sits on an automatic control, and has a note that it is not in effect because the control's check passes.

Here the confirmation for clearing does not depend on which refusal message he got. It says that any comment saved with the attestation will be deleted and that clearing cannot be undone. For an accepted risk, it says "reason" in place of "comment." It leaves out the sentence "Clearing also deletes any comment that couldn't be loaded," yet the deletion happens all the same.